**Q: Starting a new Claude Agent SDK project with the Agent SDK Development Plugin: what do I type, and must I give a name up front?**

Use the `/new-sdk-app` command. It is interactive and guides you through creating a new Claude Agent SDK application. The project name is optional on the command line, so both of these forms work.

With a name:

```bash
/new-sdk-app my-project-name
```

On its own:

```bash
/new-sdk-app
```

If you leave the name out, the command asks for it among its other questions. An example from the plugin's README is `/new-sdk-app customer-support-agent`, which creates an Agent SDK project for a customer support agent.